A developer on a travel-itinerary app has just registered an AWS KMS key in the Claude Console. Before linking it permanently to a workspace, he wants proof that Anthropic can reach the key with the policy he wrote.

Claude Platform has a built-in check for customer-managed encryption keys (CMEK), the keys you create in your own cloud account to protect Claude data. On the Data retention page, find the key in the **Encryption keys** list and click **Verify** beside it. A passing check displays **Connected**. A failing one displays **Connection failed**, and the next stop is the CMEK troubleshooting guidance.

If he looks in AWS CloudTrail afterward, he'll see four access-denied errors for each check of the key in Claude. These are expected and can be filtered out.